Git is signed in on the machine, and cloning the private repository by hand works for Elena. Yet after her company puts its session machines behind a self-hosted Agent Proxy, the automatic clone at session start doesn't use that sign-in.

This is how the Claude Code self-hosted runner behaves (self-hosted environments are in public beta on Team and Enterprise plans). Behind a self-hosted Agent Proxy, the runner's HTTPS clone goes through the Agent Proxy without the machine's own git sign-in. Elena's fix is to save that credential in a Claude Tag bundle instead of relying on the one stored on the host.

Two setups are exceptions. The rule doesn't apply when the runner uses Anthropic-managed git, which `--use-anthropic-git-proxy` turns on for github.com repositories, or when it uses a `checkout` lifecycle hook.